`--metadata <key=value>` is a Claude Code CLI flag, requiring v2.1.328 or later, that labels a new session for the orchestrator's `--hook-label`. It is used together with `--environment`, which creates a new cloud session on the self-hosted environment with the given ID. The flag is repeatable, so one command can pass it more than once.

```bash
claude -p "Run the build" --environment ccpool_abc123 --metadata size=large
```

Don't put secrets in these labels.